Amara looks after the shared Python environment of a university research lab. Two groups have asked for newer Claude models, one in the Sonnet line and one preview model, and she would like to do a single dependency update that satisfies both. The environment holds version 0.79.0 of the Anthropic Python SDK.

The Anthropic Python SDK added `claude-sonnet-4-6` in version 0.80.0, released on 2026-02-17. Support for `claude-mythos-preview` followed in version 0.90.0, released on 2026-04-07. The lab's 0.79.0 install predates both. An update to 0.80.0 would serve only the group that wants `claude-sonnet-4-6`, so Amara should pick at least 0.90.0, the first release to come after both additions.